**I'm the Claude Code enthusiast on my team. Should I build a dedicated site or portal for my tips?**

Probably not. Anthropic's Claude Code champion kit, a guide for the engineer who helps teammates adopt Claude Code, advises posting examples wherever your team already reads. The aim is to put them in the path of normal work, so colleagues come across them while doing what they would do anyway, and to avoid creating a new destination they have to remember to visit. In practice that means places such as a `#claude-code` or general engineering channel, pull-request descriptions, standups or weekly written updates, and the team wiki or internal documentation you already have.